Form inputs are masked inside the browser, and a browser that sends Global Privacy Control goes unrecorded. Those two claims appear in a Claude marketplace listing and describe how visitor sessions are captured on a user's own website. The site owner installs the tag that records the sessions and also discloses it to visitors. The plugin that reads these recorded sessions is Anry, from Flowganise Pty Ltd.